**Which types do I rename for a beta batch?**

*I'm porting our Go batch job to `client.Beta.Messages.Batches`. Could someone spell out the type names so I can do the replacement in one pass?*

The Claude Go SDK gives each Message Batch type a counterpart prefixed with `Beta`. The beta types include these:

| Regular type | Beta type |
|---|---|
| `MessageBatchNewParams` | `BetaMessageBatchNewParams` |
| `MessageBatchNewParamsRequest` | `BetaMessageBatchNewParamsRequest` |
| `MessageBatchNewParamsRequestParams` | `BetaMessageBatchNewParamsRequestParams` |
| `MessageBatchGetParams` | `BetaMessageBatchGetParams` |
| `MessageBatchResultsParams` | `BetaMessageBatchResultsParams` |
| `MessageBatchSucceededResult` | `BetaMessageBatchSucceededResult` |

The first three build the batch, each request in it, and that request's parameters. The next two are passed when you poll for status and when you fetch results. The last one is the type for a request that succeeded. Remember the messages too: inside the beta request parameters, `Messages` holds `BetaMessageParam` values.